The head of a small game studio's operations team notices that her engineers lose much of each investigation to switching windows, moving from one application to another before they can think about the problem itself. She is looking for something that cuts down the switching.

The marketplace listing for the Coralogix plugin for Claude presents exactly this as its benefit: "Spend less time jumping between tools and more time understanding what your telemetry is telling you." Telemetry here refers to the logs, metrics and traces that a team keeps in Coralogix. The listing's route to that benefit is to let Claude work with this data, so that engineers can run queries and inspect incidents and alert details through natural language. The time saving is the listing's own claim about the plugin.